A delivery van should roll in from the edge and park in the middle of the picture: that is the Slack GIF Lucía, a logistics coordinator, has in mind for shipment updates. In Anthropic's slack-gif-creator skill, a toolkit Claude uses for Slack GIFs, this is the slide animation, which moves an object from off-screen into position.

The start position lies outside the frame bounds and the end position is the target location. Movement between them comes from `interpolate()` in `core.easing`, whose easing options give smooth motion instead of linear motion. It takes a progress value `t` from 0.0 to 1.0:

```python
from core.easing import interpolate

y = interpolate(start=0, end=400, t=t, easing='ease_out')
```

With `easing='ease_out'` the van comes to a smooth stop. If Lucía wants it to overshoot its parking spot, the skill says to use `easing='back_out'` instead.